**Answering a slow custom tool call from your own code**

A custom tool may need longer than 325 seconds to produce its result. If your own code answers the call directly, that call carries no time limit of its own. If an SDK helper runs the tool, the latest SDK version allows 325 seconds, a figure that covers tools apart from `bash` and MCP tools. The helpers in question are `EnvironmentWorker` and the session tool runner, in Claude Managed Agents sessions with async tools (beta).